**Where the `ant__` rule is enforced**

The prefix `ant__` is reserved in Claude Managed Agents (beta), so custom tool names must not start with it. Two requests check it. An update to an agent that has such a tool fails with a 400 error until `tools` is sent without the name. Creating a session fails with a 400 error when the session's agent, or an agent in `workflows.predefined_agents` or `subagents.predefined_agents`, has one. Rename or remove the tool in the update that turns on dynamic workflows, which use the `multiagent_20261001` type that Amazon Bedrock lacks.